Slide bytes and result bytes travel directly between two endpoints: the client on one side and Strand AI-managed storage on the other. That is how file transfer works for researchers who predict spatial proteomics from H&E histology slides in Claude by means of the Strand AI connector.